When a plant's stoppages are heavily logged under the reason code "Other," any ranking by reason cannot be trusted. The report should state this openly, and the coding gap counts as a problem that deserves its own fix. Reason code coverage is handled this way, as a separate finding, by the Claude for Manufacturing plugin's breakdown-diagnosis skill in its bad actor mode, which ranks assets by downtime minutes and failure frequency.